**API tracing is on, yet our self-hosted sandbox tools leave no spans. Bug?**

*I expected the Claude API to report every tool that a Managed Agents session uses.*

It's not a bug. In a Managed Agents self-hosted sandbox, your sandbox runs the tools, so their OpenTelemetry spans come from the Anthropic SDK and not from the API. The environment worker in the Python, TypeScript, and Go SDKs traces each tool that it runs and each request that it sends, and groups them under one `anthropic.environment.work` span per work item. Two things have to be in place. Set up SDK tracing in the process that runs the worker, and allow network traffic from the sandbox to your observability platform or OpenTelemetry Collector. When the worker sends a tool result, that request's API span nests under its SDK span.